Which Claude models can a product call while its customer's own Claude organization pays? From the 4.x versions, the supported IDs are `claude-opus-4-8`, `claude-opus-4-7`, `claude-opus-4-6`, `claude-sonnet-4-6`, `claude-opus-4-5-20251101`, and `claude-haiku-4-5-20251001`. Version 5 and later adds `claude-fable-5-2`, `claude-mythos-5-2`, `claude-fable-5-1`, `claude-mythos-5-1`, `claude-fable-5`, `claude-mythos-5`, `claude-opus-5-6`, `claude-opus-5-5`, `claude-opus-5`, `claude-sonnet-5-6`, `claude-sonnet-5-5`, `claude-sonnet-5`, and `claude-haiku-5-5`. One more ID, `claude-mythos-preview`, completes the set. Together they form the supported model list for Linked billing, in beta on the Claude API.